**New to Claude Code here. What does "auto" mean for compaction, and should I change it?**

`auto` is the default value of the auto-compact window, which is how full the context window can get before Claude Code compacts your conversation. Anthropic tunes it per model for the best cost and performance, and it is the recommended setting, so you can leave it alone.

On current models with a native 1M context window, `auto` is 400K. Those models include the Fable models, Sonnet 5 and later, Haiku 5.5, and Opus 4.7 and later. At 400K, compaction actually runs at about 367K tokens. It runs later in some cases, for example in Desktop scheduled tasks, cloud scheduled tasks, or Claude Code versions before v2.1.334, which use 1M.